**Worked example: scheduling a standup with the Zoom plugin's sample Team Chat bot**

The Zoom plugin in Anthropic's `knowledge-work-plugins` repository demonstrates skill chaining, where several of its skills handle one request in turn, with this Zoom Team Chat command:

`/bot schedule a team standup tomorrow at 10am for 30 minutes`

The intended chain has four links: `zoom-team-chat` receives the command via webhook, the language model parses a "create_meeting" intent, `zoom-rest-api` creates the meeting, and `zoom-team-chat` sends a confirmation with buttons.

The command arrives as a `bot_notification` event. The handler takes `toJid`, `cmd` and `accountId` from the payload, sends `cmd` to the model through `callClaude(cmd)`, and runs `parseIntent` on the reply. When `intent.type === 'create_meeting'` it calls `handleCreateMeeting`; for anything else it relays the reply with `sendTextMessage(toJid, accountId, llmResponse)`.

Inside `handleCreateMeeting`, the bot pulls the details out of the intent and makes a POST request, authorized with a user access token. The value `type: 2` means a scheduled meeting.

```javascript
const { topic, start_time, duration } = intent.details;

const meeting = await fetch('https://api.zoom.us/v2/users/me/meetings', {
  method: 'POST',
  headers: {
    'Authorization': `Bearer ${userAccessToken}`,
    'Content-Type': 'application/json'
  },
  body: JSON.stringify({
    topic,
    type: 2, // Scheduled meeting
    start_time,
    duration
  })
});

const meetingData = await meeting.json();
```

The confirmation then goes back to Team Chat through `sendChatbotMessage`. Its `head` is `{ text: 'Meeting Created' }`. Its `body` is an array of three elements: a `message` saying that the meeting was created successfully, a `fields` element whose key/value items give the start time, the duration and the meeting's `join_url`, and an `actions` element holding the buttons.